Questions come up unpredictably while a developer builds assistants for a yarn and craft supplies shop. In the morning she asks Claude Code how to cache a long prompt, and by afternoon she is asking how price changes should be handled for staff. She has started a notes file to feed in background for each topic.

The Claude Code plugin from Claude for commerce, Anthropic's open-source blueprint for shopping and merchant agents, already carries that background. Besides its four commands, it includes six skills, one per topic:

- architecture
- prompt caching
- UI as tools
- trust and safety
- evals
- merchant operations

A skill loads whenever a Claude Code conversation matches it, so her caching question brings in the prompt caching skill and her store-operations question brings in merchant operations. These six belong to the plugin and are distinct from the five skills that each commerce agent loads.